The Zip plugin for Claude, which connects Claude to the Zip procurement platform, lists its tools by name in the Claude Marketplace. Among them are lookups for documents and transactions: `get_agreement`, `get_invoice`, `get_credit_memo`, `get_change_order`, `get_item_receipt`, `get_payout`, `get_cash_back`, `get_payment_terms` and `get_product`. Two more listed tools concern attachments, namely `get_attachment` and `get_attachment_download_url`.